All forty subtitle files have been checked, and a streaming service's agent has passed Claude the findings for the last one. With nothing new to report, the developer's code drops the job and sends nothing further.

Under async tools on the Claude Messages API, the API reads a call's state only from the conversation. The last findings went out in a progress update, a `tool_result` with `status: "running"`, so the call still looks unfinished and Claude might wait for more. Even when a running result already carried the last output, the application ends the call with a final result that has short `content`:

```json
{
  "type": "tool_result",
  "tool_use_id": "toolu_01",
  "content": "Job 12 has finished."
}
```

No `status` is needed on a final result. It must come after a response from Claude to the previous update, and nothing more is sent for that call afterward.